Before the overnight production report in Claude for Manufacturing begins, Claude has to locate the plant's profile and any rate. It does so with a shared script, run from the task's own folder without any `cd` into the plugin:

```
python3 -I <this skill's folder>/../../shared/scripts/plant_setup.py find
```

After carrying out the script's `setup_page_first` step, Claude reads the profile from `profile_path` and any rate from `rates_path`. This lookup is the first thing the `morning-plant-pulse` skill asks for.